Diego is mocking up a chat-style view of an agent thread and needs a realistic test fixture for a message that a person sent. He has been inventing field names and suspects they will not match the real payload.

Anthropic's example 200 response for the beta List Session Thread Events endpoint of Claude Managed Agents on Amazon Bedrock shows a `user.message` event he can model:

```json
{
  "id": "sevt_011CZkZGPp1iBcp4kaQSihUm",
  "content": [
    {
      "text": "Summarize claim 2291.",
      "type": "text"
    }
  ],
  "sent_by": {
    "arn": "arn:aws:iam::111122223333:role/ExampleRole",
    "role_id": "AROAEXAMPLEID",
    "type": "role_actor"
  },
  "type": "user.message",
  "processed_at": "2026-03-15T10:00:00Z"
}
```

In that example, the `id` begins with `sevt_`. The `content` field is an array of blocks, here a single block whose `type` is `text`. A `sent_by` object describes the sender, the top-level `type` names the kind of event, and `processed_at` holds a timestamp. Diego places this object inside the response's `data` array in his fixture.